**Q: My wrapper gives every slow tool call `status: "running"` first. A wait is slow by definition, so does `wait` go through that path too?**

Exclude it. In async tools on the Claude Messages API, the answer to a `wait` call is an ordinary `tool_result` block and can't be a running result. You delay it by not answering yet. When the hold ends, put the answer in the next `user` message along with any late results, which are further results for calls that you first answered as running:

```json
[
  { "type": "tool_result", "tool_use_id": "toolu_02", "content": "A result arrived." },
  { "type": "tool_result", "tool_use_id": "toolu_01", "content": "Export finished." }
]
```

Here `toolu_02` is the `wait` call, and `toolu_01` is the earlier slow call.